**A colleague claims that once the log's signing key changes, all the old Access Transparency entries must be re-verified one by one under the new key. True?**

It isn't. A checkpoint in the transparency log (beta) is a signed statement that commits to the whole history. Two steps are enough after a rotation: verify one checkpoint signed by the new key, and verify a consistency proof leading to it from the checkpoint you saved. Together those also cover every earlier entry.

Your saved checkpoint stays a valid starting point. The append-only proof from it to a newer checkpoint, which shows that the log only grew, doesn't depend on which key signed the saved one.